**Two Kinds of Democratization: Coding Skills and Security Knowledge**

The "Impact trends: What agents may change in 2026" part of Anthropic's 2026 Agentic Coding Trends Report covers three trends: productivity gains reshaping software development economics (Trend 6), non-technical use cases expanding across organizations (Trend 7), and agentic coding improving security defenses but also offensive uses (Trend 8). Trends 7 and 8 both predict that a specialized capability will become democratized, that is, available to a wider group.

| | Trend 7 | Trend 8 |
|---|---|---|
| What spreads | Coding capabilities | Security knowledge |
| Who gains it | Non-technical teams across sales, marketing, legal and operations | Any engineer, with improved agents |
| What they can do | Automate workflows and build tools | Deliver in-depth security reviews, hardening and monitoring |
| Role left for specialists | Little or no engineering intervention or coding expertise is needed | Engineers still need to consider security and consult with specialists |

For Trend 7, Anthropic anticipates steady growth in agentic coding by functional and business-process teams, who solve problems they experience and improve processes they use daily. It expects this to be one of the most significant trends of 2026. Domain experts, the hands-on people who understand a problem deeply, are predicted to gain the confidence to initiate solutions with agents themselves, which removes the bottleneck of filing a ticket and waiting for a development team. Gains are expected to reach entire organizations: problems not worth engineering time get solved, experimental workflows become trivial to attempt, and manual processes get automated.

In Trend 8, the work that opens up to engineers previously required specialized expertise, and the report expects hardened, secure applications to become easier to build.